A backend engineer wants an agent to be able to say "send workers to look at these companies" while her own code does the actual launching and limits how many run at once. The Research Desk workshop app, in Anthropic's anthropics/cwc-workshops repository, shows this arrangement on Claude Managed Agents.

The head of research, the agent that users chat with, has a custom tool named `dispatch_analysts`. The orchestrator in `src/lib/orchestrator.ts` watches the head's session server-side and answers those tool calls, using custom tools together with the `requires_action` mechanism. It responds by fanning out analyst sessions: one per ticker, with bounded concurrency, run by the server in `src/lib/analysis.ts`. Progress appears inline in the chat, every session links to the Console, and the ranked report comes back in the same conversation.